# Troubleshooting: Get Project Tags returns an error

This entry covers failed calls to `GET /v1/organizations/apps/projects/{claude_project_id}/tags`, the Claude Admin API endpoint that retrieves a project's tags.

## The response is `404`

Two conditions specific to this endpoint produce a `404`.

- **The beta header is missing.** Every request has to carry `anthropic-beta: ce-project-tags-2026-10-09`. If you built the HTTP request by hand, inspect the headers that were actually sent. Calls made through the SDKs or the `ant` CLI get the header automatically.
- **The organization has no access to project tags.** The Admin API for project tags is a beta offered to eligible Claude Enterprise organizations. An organization without access receives `404` even when the header is correct.

Check the header first, since you can fix it in your own request. If it's present and spelled exactly, confirm that your organization has access to the feature.

## The response is `400` or `403`

Read `error.details.error_code` in the response body. The endpoint has two specific codes:

| `error.details.error_code` | HTTP status |
|---|---|
| `cmek_key_disabled` | 400 |
| `sandbox_egress_restricted` | 403 |

Like any method, this one can also return the API's general HTTP errors, so look at the code in the body before concluding that a given status means one of these two cases.

## You aren't sure that the key is right

Verify two properties of the credential. It must be an Admin API key at the organization level, and it must have the `read:project_tags` scope. That combination is the credential that Get Project Tags accepts.